**Q: I just installed Tribe AI's Brand Voice plugin for Claude Cowork. How does it know what to search for when it goes hunting for our brand materials?**

The plugin's discover-brand skill, which you run with the slash command `/brand-voice:discover-brand`, comes with a reference file named search-strategies.md. That file lists query patterns and tips written separately for each platform, with the aim of finding as much brand material as possible. Among the platforms it covers are Notion, Atlassian Confluence, Box, Google Drive, Microsoft 365 (meaning SharePoint and OneDrive) and Slack. For each one it gives example search terms, such as "brand guidelines" or "style guide", and advice on where brand documents tend to be kept on that platform.